**Briefing: what the ngrok plugin can show about an account**

*What it is.* The ngrok plugin appears in the Claude marketplace on claude.com with an "Add to Claude" option. Its listing pitches it as a means of getting apps, APIs, agents and devices online securely, and names three activities: adding login, blocking bad traffic and debugging every request.

*What ngrok says it does.* By the listing's description, ngrok is developer infrastructure for routing and securing traffic bound for apps, APIs and AI models. It handles connectivity among the tools and platforms used to put services online, wherever those services are deployed and whichever network they are on.

*Plan and usage.* The listing says that the plugin can tell users what their plan includes and what they are using.

*Inventory.* Twelve tools begin with `gw_list_`. Grouped by the subjects in their names, they are:

- Endpoints and addresses: `gw_list_endpoints`, `gw_list_domains`, `gw_list_tcp_addresses`
- Agents, operators and users: `gw_list_agents`, `gw_list_kubernetes_operators`, `gw_list_app_users`
- IP policies: `gw_list_ip_policies`, `gw_list_ip_policy_rules`
- Secrets and certificates: `gw_list_secrets`, `gw_list_certificate_authorities`
- Events: `gw_list_event_destinations`, `gw_list_event_subscriptions`

A team that wants an overview of its ngrok setup can therefore put two kinds of question to Claude: one about the plan and its usage, and one about the items, such as domains or endpoints, for which a listing tool exists.